One model can serve a software company both as an option its customers select and as a component inside the product. Claude fills both roles at Hebbia, according to Anthropic's case study of that knowledge work platform. Customers can pick Claude as the model for their analysis, while Hebbia's own team relies on it to build and run core platform features.